**Worked example: from triage to a privacy impact assessment with `privacy-legal`**

This walk-through uses the sample inputs from the README of the `privacy-legal` plugin in Anthropic's Claude for Legal repository. A PIA is a privacy impact assessment, a DPIA is a data protection impact assessment, and a DPA is a data processing agreement.

**Before starting.** The team has completed the first run, `/privacy-legal:cold-start-interview`. That interview asked whether the team is a controller or processor, which regulations actually apply, and what it will and won't accept in a DPA. The plugin also read three seed documents (the privacy policy, the DPA template and one PIA the team is happy with) to learn the team's positions and house style.

**Triage.** A new feature or processing activity is described in one line:

```
/privacy-legal:use-case-triage "Marketing wants to use behavioral data for ad personalization"
```

The command returns one of four classifications: PROCEED, PIA REQUIRED, DPIA MANDATORY or STOP. A conditions table and a lawful basis question come with it, and the skill includes a policy conflict check and handoffs. It also offers to start the PIA in the same conversation.

**Generation.** A PIA can also be requested by naming the feature directly:

```
/privacy-legal:pia-generation "Location sharing feature"
```

The plugin asks intake questions, writes the PIA in the team's house format, runs a policy diff as a consistency check, and ends with a conditions list.

**Review.** Neither result is final. The README states that every output is a draft for attorney review, cited, flagged and gated, and not a legal conclusion. The plugin reads, applies the playbook, finds issues and drafts; a lawyer reviews, verifies and decides.